**Live demo tomorrow with a brand-new JSON schema. Anything that could make the opening request lag?**

*It's Claude Sonnet 4.6 with structured outputs, and I'd hate an awkward pause on stage.*

Yes, one thing. On Claude 5.5 and earlier models, Claude Sonnet 4.6 among them, the Claude API compiles each schema into a grammar before using it. The first time you send a particular schema, the request takes additional time while that compilation runs.

The compiled grammar is then cached for 24 hours from its last use, and subsequent requests are much faster. A rehearsal call with the final schema shortly before the demo absorbs the one-time delay. Avoid structural edits after that call, since changing the schema's structure invalidates the cache and brings the compile step back.